**Page limits in `k12-lesson-differentiation` for social studies**

The `k12-lesson-differentiation` skill, part of the anthropics/k12-teacher-skills repository and included with Claude for Teachers, caps the length of the documents it produces for social studies lessons. The teacher document, which is the differentiation plan, may run to a maximum of 3 pages. Student worksheets are limited to a maximum of 2 pages each. There are three worksheets, one apiece for Group A (Below), Group B (At) and Group C (Above).